**Hallucination risk factors in Claude vision**

Hallucinations and mistakes in Claude vision are associated with three kinds of input: low-quality images, rotated images, and very small images under 200 pixels. This holds across Claude models, Claude Opus 5.6 included, so pictures should be clear and not too blurry or pixelated. Counting carries a related caveat. Object counts are approximate and might not be exact, particularly when the image holds a large number of small objects.